A marathon training coach app sorts each piece of Claude's reply into a handler. The C# developer has covered every tool result and everything related to MCP, but some blocks still land in the catch-all branch.

Those blocks belong to the rest of the union. In the C# SDK, a `BetaMessage` from the beta Messages endpoint holds `BetaContentBlock` items, and that type has 18 variants. Seven are non-MCP tool results and three cover MCP. Eight remain, each narrowed with its own `TryPick*` method:

- `Text`
- `Thinking`
- `RedactedThinking`
- `ToolUse`
- `ServerToolUse`
- `ContainerUpload`
- `Compaction`
- `Fallback`

The method name is `TryPick` followed by the variant, as in `block.TryPickToolUse(out BetaToolUseBlock? tu)` or `block.TryPickCompaction(out BetaCompactionBlock? compaction)`. The handler for `Compaction` needs care, because that block's `Content` can hold secrets and should not be shown or logged.